**Setting up a Java language server for Claude Code by hand**

When Eclipse JDT.LS is installed without a package manager, the end result is a wrapper script called `jdtls` that sits in your PATH. Before creating that script, you fetch the server from the releases page at https://download.eclipse.org/jdtls/snapshots/ and extract it into a directory of your choice, such as `~/.local/share/jdtls`. Linux distributions other than Arch Linux require this route. The procedure is the manual installation described for jdtls-lsp, Anthropic's Claude Code plugin for Java.